Ade is a computer science student who already has a rough idea of what Claude Code does. What holds her back is practical: she has not set it up on her laptop, and she isn't sure what to ask once it is running. She has a weekend free and wants guided steps for getting started.

On Claude Academy, the course Claude Code 101 has a part for this stage, called "Your first prompt". It is the second of the course's four parts and contains two lessons. "Installing Claude Code" comes first and deals with setup. The lesson after it, "Your first prompt", shares its title with the part. Ade should open Claude Code 101 and take those two lessons in that order.